`$temporary->expiresAt?->format(DATE_ATOM)` prints the expiry time of a file just uploaded to the Claude Files API with the Anthropic PHP SDK (0.43.0 or later, no beta header). In the example, `expiresInSeconds: 86400` makes the file expire 86,400 seconds after upload, a setting that cannot be altered later. The nullsafe operator `?->` is there because `expiresAt` is `null` when a file has no expiry. Expiry is not a guaranteed-deletion control.

```php
use Anthropic\Core\FileParam;

$temporary = $client->files->upload(
    file: FileParam::fromString($content, 'report.txt', contentType: 'text/plain'),
    expiresInSeconds: 86400,
);
echo $temporary->expiresAt?->format(DATE_ATOM), "\n";
```